**Q: Arguments to `client.init()` in the web Zoom Video SDK? Also, what turns on HD?**

The call is `await client.init(language, dependentAssets, options)`. The Session Join Pattern example in the Zoom plugin, a partner-built Claude plugin in Anthropic's knowledge-work-plugins repository, passes `'en-US'` as the language, `'Global'` as `dependentAssets`, and `{ patchJsMedia: true }` as the options. In place of `'Global'`, `dependentAssets` can be `'CDN'`, `'CN'` or a custom path. For HD video, the example points to the option `webrtc: true`, which it leaves commented out.

```javascript
const config = {
  language: 'en-US',
  dependentAssets: 'Global',  // or 'CDN', 'CN', or custom path
  options: {
    patchJsMedia: true,
    // webrtc: true,  // Enable for HD video
  }
};

await client.init(config.language, config.dependentAssets, config.options);
```